To turn Claude's schema-shaped reply into a Python dict, go through `response.content`, take the first block whose `type` is `"text"`, and pass its `text` to `json.loads()`. Here `response` is the result of a Python SDK call to `client.messages.create()` that set `output_config={"format": {"type": "json_schema", "schema": {...}}}`.

```python
text = next(block.text for block in response.content if block.type == "text")
contact = json.loads(text)
print(contact)
```

This works because the structured outputs feature places its JSON inside the text content block.